**Building complex automation out of simple slash commands**

A Claude Code task that outgrows one slash command can be split across several commands that share state from one invocation to the next. Guidance on doing this, treating simple commands as building blocks for larger automation, is in Anthropic's claude-plugins-official repository on GitHub. It sits in the plugin-dev plugin, whose command-development skill includes a reference on multi-step command sequences and composition patterns. That reference file is named `advanced-workflows.md`, and its title is "Advanced Workflow Patterns".